**Worked example: why Chain 5 needs its middle timestamp**

The supplier-caused flag (contract version 2) is the payload that `root-cause-capa` passes to `supplier-quote-request` in Chain 5, "supplier-caused escape to alternate source", of Anthropic's claude-for-manufacturing plugin. The chain uses three timestamps:

| Stamp | Written by | Role |
|---|---|---|
| `escape_detected_at` | `ncr-writeup`, carried forward from `ncr.md` | Opens the window; required when `escape_occurred` |
| `determination_made_at` | `root-cause-capa`, when the flag is raised | Middle stamp; required |
| `rfq_issued_at` | `supplier-quote-request` | Closes the window |

The contract illustrates the design with a hypothetical: the plugin cuts the handoff from two weeks to two days while the investigation still takes a week. Suppose the stretch before the determination is one week in both cases.

- Before: 7 days up to the determination plus 14 days of handoff gives 21 days.
- After: 7 days up to the determination plus 2 days of handoff gives 9 days.

With all three stamps, the record shows that the first segment stayed at 7 days and the second fell from 14 to 2. With only the outer two, it shows 21 days becoming 9 and says nothing about the cause. The contract segments the metric deliberately for this reason: "One blended figure would hide which half moved."

Everything in that comparison depends on `determination_made_at`. The other two stamps bracket the window and are obvious, while the middle one separates investigation time from handoff time. The contract identifies it as the likeliest field to be dropped and as unrecoverable once lost. Without it, the handoff dead time that Chain 5 eliminates is masked by an investigation that can legitimately run for weeks.